**On-call runbook: Claude traffic has been rerouted**

Use this when live conversations on Claude models with preserved thinking start reaching a different model, account or cloud. Preserved thinking governs whether thinking blocks, the reasoning returned in earlier assistant turns, are usable when resent.

**Step 1. Identify what moved the traffic.** The application may not have done it. A router, a fallback after a refusal or a server-side fallback can change the model, and a model from another provider can take a turn. In every case, leave the client sending the whole conversation.

**Step 2. Look for `fallback` blocks.** A turn containing one follows a separate rule about which blocks to leave out when it is sent back. Apply that rule to those turns.

**Step 3. Check the destination's support for system messages.** The system prompt, tools and earlier messages normally stay unchanged through a switch. A model that doesn't accept system messages is the exception, and any switch might select one.

**Step 4. If the account or cloud platform changed,** treat it as a model switch and send the full history. Expect drops for blocks from these models, which work only in their originating account or a linked one:

- Claude Fable 5.2
- Claude Mythos 5.2
- Claude Opus 5.6
- Claude Sonnet 5.6
- Claude Sonnet 5.5
- Claude Haiku 5.5

Those drops are unbilled and don't fail the request. Each platform defines what your account is.

**Step 5. Triage what remains.** A 403 error in Claude Code or the Claude Agent SDK can mean that the conversation came from another organization. For other drops, remember that the API can also discard blocks from an account not in good standing.